"Claude is our connector," said William Bondurant, CTO of RAINN (the Rape, Abuse & Incest National Network). He explained that Claude lets RAINN run one suite, integrated with the applications it already uses, instead of a stack of separate solutions. As an example, RAINN's finance team works inside Excel with connectors Claude provides to the organization's accounting and personnel management tools.